**Export > PDF for a live artifact**

The **PDF** option under **Export** saves a copy of a live artifact in Claude Desktop on third-party (3P). Open the artifact, click **⋯**, select **Export**, and click **PDF**. Before Claude Desktop 20.3155.0, click **⋯** and then **Download as PDF**. The PDF shows the page as it looks now and isn't interactive. To keep a design or slide deck, export it to a file.